**Periodic pings to the Claude API: what they cover in the Anthropic Java SDK**

Periodic pings are sent by the Anthropic Java SDK to the Claude API so that the connection stays alive. Their target is the kind of network that drops a connection once it has been idle for some time. The pings reduce the impact of those networks but do not guarantee that a long request survives. A large `maxTokens` value on a non-streaming request therefore remains something to avoid, and streaming remains the option to consider for longer-running requests.